A landscaping company's quoting tool drafts with a Claude Sonnet model and reviews with a Claude Opus model, and one shared `VERSION` setting picks the number for both. With the setting at 4.6 all is well. The developer now plans to raise it to 4.8.

The shared setting breaks at that point. Version 4.6 is current in two families, as Claude Opus 4.6 (`claude-opus-4-6`) and Claude Sonnet 4.6 (`claude-sonnet-4-6`). Versions 4.7 and 4.8 are current only for Opus, as `claude-opus-4-7` and `claude-opus-4-8`. All four models are Active with a 1M context window and 128K max output, so those two limits are the same in any pairing. Two separate settings, each holding an exact ID, avoid a constructed ID and the API error it would cause:

```python
DRAFT_MODEL = "claude-sonnet-4-6"
REVIEW_MODEL = "claude-opus-4-8"
```